"What number counts as passing?" asks the support lead at a bike-share service, where a developer wants to replace the current ticket router with one built on the Claude API. The developer has test tickets with known correct intents (the category each ticket belongs to) but no pass mark.

Anthropic offers two example thresholds for a Claude ticket-routing classifier:

- **Accuracy:** 95 percent, out of 100 tests.
- **Cost per classification:** a 50 percent reduction on average, across 100 tests, from the current routing method.

To apply them, the developer runs 100 test tickets, compares each predicted intent with the actual intent, and calculates cost from the input and output tokens in each API response's usage statistics. The cost target is relative, so the average is compared with what the existing router costs per ticket. Both figures are examples of clearly established thresholds.